Asking "why is our AWS bill higher?" got Kwame, a startup's technical cofounder, a general summary that nobody acted on. He needs wording that yields a list of specific problems with a responsible team for each.

Claude Cowork's cloud cost anomaly workflow suggests a prompt for this. After putting the billing CSV, tag-to-team mapping, and last month's report in a folder and giving Claude access to it in the Claude desktop app, Kwame copies this in:

```
Compare this month's AWS costs to the trailing three-month average by service and tag:team. Flag any line more than 20% over trend, trace each to the workload or change behind it, and write the cost-anomaly report with an owner and recommended action for every item. Put a one-line summary for the infra channel at the top.
```

The prompt sets a baseline and threshold, and it asks for causes, owners, and recommended actions.